`tunnel-connect` is one of five Kubernetes Secrets you may find for a Helm install of a Claude Enterprise MCP tunnel:

- `mcp-tunnel`: certificate authority (CA) and server certificate, stored by setup
- `tunnel-connect`: connect token
- `tunnel-setup`: setup token
- `tunnel-ca`: your own CA
- `tunnel-tls`: your own server certificate

Replacing a connect token or your own CA changes a name. When removing the install, list them with `kubectl -n mcp-tunnel get secrets` and name each one found in the delete command:

```bash
kubectl -n mcp-tunnel delete secret mcp-tunnel tunnel-connect
```